**Q: Our tool schemas are generated from code, and they pass a regular JSON Schema validator. Is that proof they're fine for Claude's strict mode?**

Not by itself. A strict tool's `input_schema` in the Claude API is written in standard JSON Schema format, but limitations apply and only a subset of JSON Schema is supported. A schema can be valid under the full standard and still use something outside that subset, so compare the generated output with Anthropic's JSON Schema limitations before adding `"strict": true`. As a reference point, this schema works for a strict tool:

```json
{
  "type": "object",
  "properties": {
    "location": {"type": "string"},
    "unit": {"type": "string", "enum": ["celsius", "fahrenheit"]}
  },
  "required": ["location"],
  "additionalProperties": false
}
```

It uses `type`, `properties`, `enum`, `required` and `additionalProperties`.